Priya, a stewardship associate at a food bank, is preparing acknowledgments and keeps a sticky-note list of who gave how much to which appeal. The list is incomplete, and she suspects one supporter has been giving less often. The Blackbaud connector in Claude replaces the notes with gift records from Raiser's Edge NXT. Each shows the donation amount, the date, the donor and the associated campaign. With the connector active, she can ask Claude for a named donor's donations over the past year with amounts, dates and campaigns included. Gift records serve three jobs she has in front of her: preparing acknowledgments, reviewing a donor's engagement and analyzing giving patterns. Claude shows only the gifts that her Blackbaud account is authorized to access.